**My understanding is that the moment a user gets blocked by IP, whatever Claude is doing for them stops. Correct?**

Not in a Claude Enterprise organization. The IP allowlist (beta) has a limit here: a task that Claude is already working on in a chat at the time of the block can keep going for up to 24 hours. What the user loses is access. From an address outside the listed IP ranges, they can neither open that chat nor control it. So the work may carry on for as long as a day while the user, from that network, has no way to steer it.